Diego leads a web agency team. He has written three shortcuts for Claude Code: one everyone on the project should have, one that suits only his own habits, and one that belongs to an add-on he is building. He needs to know where each file goes.

The plugin-dev command-development skill lists three locations for slash commands, each with a different audience:

- **Project**: `.claude/commands/`, shared with the team.
- **Personal**: `~/.claude/commands/`, for the user's own commands.
- **Plugin**: `plugin-name/commands/`, for plugin-specific commands.

The team shortcut therefore goes in the project's `.claude/commands/` folder. His private one goes in `~/.claude/commands/` under his home directory. The third goes in the `commands/` folder inside his plugin's directory, following the `plugin-name/commands/` pattern.